The first few highlights are now on a grant proposal that Kwame, a charity fundraiser, is marking up with Claude. One note is in the wrong place, several sections remain, and he has not worked out how to get the finished file.

The last three steps of the `/pdf-viewer:annotate` command, part of the PDF Viewer plugin in Anthropic's anthropics/knowledge-work-plugins repository, deal with each concern. In Review, Claude is told to show the screenshot of the page it just annotated and ask for edits, which is Kwame's moment to mention the misplaced note. In Iterate, Claude moves to the next section and repeats the process. In Finish, it reminds the user that the annotated PDF can be downloaded from the viewer toolbar, so Kwame exports his marked-up proposal from there.